`SimpleSpanProcessor` is the middle piece of a console-printing OpenTelemetry tracer provider for the Anthropic TypeScript SDK. It takes a `ConsoleSpanExporter` through its `exporter` option, and it is itself placed in the `spanProcessors` array of a `TracerProvider`. All three classes are exports of `@opentelemetry/sdk-trace`. After the provider is registered, each span is printed to the console.

```typescript
import { trace } from "@opentelemetry/api";
import { ConsoleSpanExporter, SimpleSpanProcessor, TracerProvider } from "@opentelemetry/sdk-trace";

const provider = new TracerProvider({
  spanProcessors: [new SimpleSpanProcessor({ exporter: new ConsoleSpanExporter() })],
});
trace.setGlobalTracerProvider(provider);
```